**Q: I want to build my first small eval to compare Claude models on a report-extraction prompt. What order should I do things in?**

Claude Academy's Introduction to Evals course builds a minimum viable eval, meaning a small test that models take, in six steps:

1. Choose a grader (code, a model, or a person) for each field.
2. Design the set of cases, each an input with its expected answer.
3. Write down the expected answers.
4. Set up the LLM judge, a second model that checks answers, for the free-text field. In the course's fictional Meridian example, that field is the top risk sentence.
5. Run the models and grade their answers.
6. Hand-grade a sample before you trust the judge.

Step 3 has to be finished before any model runs.